To have codebase vulnerability scanning available in every project you open with Claude Code, choose **Install for you (user scope)** when adding the Claude Security plugin. That option appears in a panel after you start a terminal session with `claude` and enter:

```text
/plugin install claude-security@claude-plugins-official
```

The command pulls from the official Anthropic marketplace. Scanning can begin once `Plugin is now active.` appears. The desktop app and the VS Code extension are other places where the plugin can be installed.